A startup's operations lead keeps receiving two separate memos whenever a big decision comes up, one about money and one about people, and she wants a single document that weighs both. While browsing agent examples, she looks for a ready-made prompt that does this.

Anthropic's claude-cookbooks repository on GitHub has one in its chief of staff agent example, which is built with the Claude Agent SDK. The example includes a custom slash command named `strategic-brief`, defined in this file:

```
claude_agent_sdk/chief_of_staff_agent/.claude/commands/strategic-brief.md
```

The command's stated purpose matches her problem: "Generate a comprehensive strategic brief by coordinating analysis from both financial and talent perspectives". To study it, she clones the repository and opens that Markdown file in the agent's `.claude/commands` folder:

```
git clone https://github.com/anthropics/claude-cookbooks.git
```